**`data_refreshed_at` is a cutoff, with no promise of completeness**

`data_refreshed_at` is returned with every response of Claude's beta Usage and Cost Analytics API. Usage that happened after this timestamp is either absent or only partly counted. The field says less about the time before it: earlier usage might be missing or partial as well. It can also be `null`, which happens when no data is available for any part of the requested range, and in that case `data` is an empty list.